Swapping in a new performance framework, new rating definitions or a new review template calls for a follow-up request in Claude Cowork. The reason is that Claude drew on whichever cycle documents were in the working folder, such as People/perf-cycle, when it built the skill. After a replacement, the administrator should ask Claude to update /manager-review.